Who sends the bill, and who explains how to get a higher quota? For Claude served through the Google-operated part of Agent Platform, the answer to both is Google Cloud, which also governs data handling. To estimate cost, consult its Generative AI pricing page and account for whether traffic uses a regional, multi-region, or global endpoint, since the choice affects the price. This arrangement describes Claude Models on Google Cloud (Google managed).